The `verdicts` field adds per-message judgments to a response file, your team's answer to a Safety Case in Enterprise Frontier Safeguards (beta). Every entry has an `item_id` (the message's ID) and a `determination`; an entry marked `violation` may also have a `policy_category`.

```json
"verdicts": [
  {
    "item_id": "msg_01XFDUDYJgAACzvnptvVoYEL",
    "determination": "violation",
    "policy_category": "cyber"
  }
]
```

You can omit the field or cover only some messages. Three things are not allowed: a `null` value, the same `item_id` twice, and an `item_id` from outside the Safety Case.